Working well with AI calls for critical evaluation, and the AI Fluency Framework applies it at the product level, the process level and the performance level. The framework's name for this competency is Discernment. It sits beside Delegation, Description and Diligence in the 4D Framework, which students are introduced to in the Claude Academy course AI Fluency for Students.